**Q: Claude just built me a widget in the Android app. How do I get it out of the chat and onto my phone? Lock screen would be ideal.**

Custom widgets in Claude for Android (beta on Pro, Max, and Ultra) aren't made for the lock screen. They work in your default home app, and there are two ways to place one.

From the chat: tap "Allow" on the widget's card if it asks, pick a size, tap "Add to home screen," and confirm when your home screen asks.

From the home screen: touch and hold it, tap "Widgets," find Claude, and add the item called Widget in the size you want. Then choose your widget from the list.